Opening a plugin to one group, removing that setting again, or changing the default installation setting for a marketplace's plugins all modify state in a Claude Enterprise organization. So do uploading a new plugin, adding a version, choosing which version members are served, and deleting a plugin. In the Plugins API, each of these is a `POST` or `DELETE` call, and a single scope on an Enterprise Admin API key authorizes the whole set. That scope is `write:plugins`. Read access is left out of it and has to come from a read scope such as `read:plugins`.